To refresh the record of which connectors respond, a user of the Regulatory Counsel Plugin in anthropics/claude-for-legal does not need to repeat the setup interview. A shortcut repeats just the `What's connected?` check from Part 0 of the interview and rewrites the `## Available integrations` table in the plugin's config CLAUDE.md. The shortcut is the `--check-integrations` flag, passed to the `regulatory-legal` plugin's `cold-start-interview` skill.